**"Verify twice" seems like cheap insurance. Keep it on Claude Opus 5?**

*It's two words. How much could it cost?*

The behavior those words trigger is what you pay for. "Verify twice" is typical of instructions written to compensate for an older model, and a newer Claude model follows such text too literally, adding tool rounds and writing. In Anthropic's support-desk evaluation, removing it cut Claude Opus 5's cost per ticket, and removing "be maximally thorough" cut the cost almost as much. You can keep a real check without the doubling: in the support-desk example, `/claude-api prompt-audit` in Claude Code replaced the verify-twice rule with an instruction to re-fetch the order and confirm each figure against the fresh lookup.